The input token count from `client.messages.count_tokens()` in the Claude API covers the whole request. That means the system prompt, the messages along with the files in them, and any tools. For an app that summarizes PDFs, the figure includes both the document and the instruction that accompanies it, such as "Please summarize this document." One exception limits what can be measured: token counting can't count a file sent by URL or by file ID, so such a file has to be given to the call as base64.